The limit on child threads in a Claude Managed Agents (beta) session is 25 at any one time, where a child thread is any thread except the primary. Going idle does not release a place; only archiving does. Several of those threads may share one `agent`, because the primary thread's agent can call multiple copies of the same subagent. Advisor consultation threads and a workflow run's threads are exempt from the count.